Channel replacement in Terraform happens when you change the `slack` argument of a Claude Tag channel resource. The new channel inherits none of the old channel's sessions or memory, nor configuration that Terraform doesn't show, such as the list of plugins. Before applying, review the old channel in claude.ai and export any transcripts you must keep. Transcripts name the channel by its agent ID. The Claude Tag API is in beta for Claude Enterprise organizations only.